# Worked Example: An Accrued Expense Account with Month End Closer

Month End Closer is a plugin for month-end close work, listed in the Claude marketplace on claude.com, that covers accruals, roll-forwards and variance commentary. This example follows one accrued expenses account through the skill for each of those tasks. The figures are illustrative.

**The accrual.** Suppose 12,000 of services were received during the month but have not yet been billed. The `accrual-schedule` skill builds the period-end accrual schedule. For this item, as for each accrual, it would compute the entry, cite the support and draft the journal entry (JE). The 12,000 JE is only a draft for the controller to approve, since the skill's JEs are not postings.

**The roll-forward.** Accrued expenses is a balance-sheet account, so the `roll-forward` skill can build a schedule for it in the close package. The schedule follows one equation: beginning balance plus activity less reversals equals ending balance. With an opening balance of 9,000, activity of 12,000 and reversals of 9,000, the account ends at 12,000. Each component of the schedule is tied to the general ledger (GL).

**The commentary.** Flux commentary explains why a line changed. The `variance-commentary` skill writes it for every profit-and-loss (P&L) and balance-sheet line over threshold, comparing the current period with both the prior period and the budget. The account here rose by 3,000 from the prior period. If that movement is over threshold, the line receives commentary, with the driver explained from the underlying activity.